**Q: Our instrumentation misses `anthropic` Python SDK 1.x traffic because the SDK uses `httpx2` now. I assume I need to install the `-httpx2` edition of the instrumentation package?**

Swapping packages is not the fix. Keep the `httpx`-patching library you have and call `httpx2.alias_httpx()`, which makes `import httpx` and `import httpcore` resolve to `httpx2` and `httpcore2` throughout the process. It must run before the instrumentation library or `httpx` is imported, so place it at the top of the application entry point:

```python
import httpx2

httpx2.alias_httpx()

# import instrumentation and application modules below
```

The same call fixes mocking libraries such as `respx` and `vcrpy`. If you come across a package named something like `*-httpx2`, verify that it is a real, populated release before depending on it.